Campgrounds that sign up for a reservation assistant usually hand setup to whoever works the front desk. The developer notices that these people often can't finish the step that puts Claude costs on the campground's own account.

That step is the approval for Linked billing, a beta on the Claude API that has a customer's Claude organization pay for an app's usage. Two conditions govern it. The person approving must hold the Admin or Billing role in the organization being linked. The approval page on `auth.claude.com` also works from whichever Claude account is signed in to the browser and offers only that account's organizations.

The developer's onboarding message should therefore ask for an Admin or Billing member of the campground's Claude organization, signed in with the account that belongs to it.